`onMixedAudioRawDataReceived`, `onOneWayAudioRawDataReceived` and `onSharedAudioRawDataReceived` are the three raw audio callbacks of `IZoomVideoSDKDelegate`, the C++ event interface of the Zoom Video SDK for Windows. Each receives an `AudioRawData*`, an object whose `GetBuffer()` method returns a PCM 16-bit buffer. Only the one-way callback has a second parameter, an `IZoomVideoSDKUser*` that identifies a user. The declarations are from the Windows API reference in the partner-built Zoom plugin of Anthropic's knowledge-work-plugins repository.

```cpp
virtual void onMixedAudioRawDataReceived(AudioRawData* data_) = 0;
virtual void onOneWayAudioRawDataReceived(AudioRawData* data_,
                                         IZoomVideoSDKUser* pUser) = 0;
virtual void onSharedAudioRawDataReceived(AudioRawData* data_) = 0;
```